**`<route>` and `<path>` in a tunneled server URL**

`<route>` and `<path>` are the variable parts around the tunnel domain in `https://<route>.<your-tunnel-domain>/<path>`, the URL format for servers behind a Claude Platform MCP tunnel (research preview). They come from different places. The route is a key listed under `gateway.config.routes` in the Helm values, and it acts as the subdomain. The path is set by the upstream MCP server: use whatever it serves at.

```yaml
gateway:
  config:
    routes:
      echo: http://hello-mcp:9000
```

With this entry for the sample MCP server, the URL is `https://echo.<your-tunnel-domain>/mcp`.